A version, a URL, or an `npm:` alias inside a `package` value is one thing to look for when Claude Code's `/status` shows a skill from your marketplace as ignored. Each `npm` plugin entry should carry a plain name like `@example/formatter` along with a `registry` field, and the marketplace should include no `command` plugin entries. These checks are the ones for a marketplace that is defined inline, using the `settings` source.